# Recipe: reusing the `ant` session loop for a new task

**Ingredients:** the Anthropic CLI `ant` at version 2.14.1 or later, `jq`, and the ID of a Claude Managed Agents session in `$SID`. The commands use beta resources, and the `beta:` prefix sets the `anthropic-beta` header.

```sh
exec {stream}< <(ant beta:sessions:events stream --session-id "$SID" \
  --transform '{type,text:content.#(type=="text").text,err:error.message}' --format jsonl)
sleep 1

ant beta:sessions:events send --session-id "$SID" > /dev/null <<'YAML'
events:
  - type: user.message
    content:
      - type: text
        text: Describe the test layout
YAML

while IFS= read -r -u "$stream" event; do
  case $(jq -r .type <<<"$event") in
    session.status_idle|session.status_terminated) break ;;
    session.error) jq -r '.err // "unknown"' <<<"$event" ;;
    agent.message) jq -r '.text // empty' <<<"$event" ;;
  esac
done
exec {stream}<&-
```

**What to change.** The prompt is the last line of the YAML heredoc. The rest of the body stays fixed: a top-level `events:` list, one `user.message` item, and a `content` entry of `type: text`. Redirecting to `/dev/null` discards the output of `send`.

**What to keep together.** The transform and the `jq` filters are a matched pair. `--transform` reduces an event to three keys, `type`, `text` and `err`, and `--format jsonl` puts each event on a single line. Renaming a key means updating the filter that reads it.

**What to leave alone.** Three lines manage the file descriptor: the process substitution that opens it, the `read -u "$stream"` that consumes it, and `exec {stream}<&-`, which closes it after the loop.

**What to check afterwards.** A task that triggers a tool call needing approval can end the script early. The loop breaks at the first `session.status_idle`, including one whose `stop_reason.type` is `requires_action`, which means that the session is waiting on the user. Running `ant beta:sessions connect "$SID"` attaches a terminal where the paused call can be allowed or denied.